**Which Claude Code render sites exist in only one app**

Some places a Claude Code mod can draw through a `ui.render` hook belong to just one app. The Desktop app alone renders `Backdrop`. The Terminal alone renders `InfoNotice`, `TurnDuration`, `ToolProgress` and `Placed`. A mod that wants to draw in the area above a tool's permission prompt is likewise limited to the Terminal, on Claude Code v2.1.333 or later, and the `e.component` value for that area is `Ask`.